# Configuration review: a static Claude API key for Claude Desktop on 3P

An administrator submitted these settings for Claude Desktop on 3P (third-party inference) before a rollout to macOS and Windows devices.

| Item | Proposed value |
|---|---|
| **Inference provider** | **Claude API** |
| **Credential kind** | **Static API key** |
| **Claude API key** | A key from the Console workspace where the engineering team uploads files |
| Delivery | Export for both platforms, deploy with MDM |

**Comment 1, blocking: the workspace.** The **Claude API key** field maps to `inferenceAnthropicApiKey`, a string key available since 1.8089.0. A static key is placed on every device, and any API key belonging to a Console workspace can access the files uploaded there. As proposed, the key on each device could reach the engineering team's uploads. Create a new key in a workspace used for nothing else.

**Comment 2, suggestion: the alternatives.** **Credential kind** has two other values for this provider. **Helper script** takes the full path of a credential helper, an executable that fetches a short-lived credential at runtime. Its configuration key is `inferenceCredentialHelper`, and it is the route to take where static keys aren't permitted. **Interactive sign-in** has users authenticate with Claude Console.

**Comment 3, approved: the procedure.** The submitter worked on an evaluation device, opened **Developer > Configure Third-Party Inference…**, and chose the provider in the **Connection** section, which is the right sequence. After replacing the key, click **Export** again, so that the `.mobileconfig` file for macOS and the `.reg` file for Windows carry the new key before MDM deployment.